# Worked example: which approvals survive a 30-day limit in Claude Desktop on 3P

An administrator confirms that all devices run Claude Desktop 2.7032.0 or later, then sets `mcpScheduledTaskApprovalLifetimeDays` to `30`. The team's scheduled tasks run weekly, so 30 days comfortably exceeds the interval. The key accepts whole numbers from `1` to `3650` as lifetimes.

**A weekly task in the Claude tab.** It calls an MCP tool with no `toolPolicy` entry. By default the prompt could offer **Allow for all scheduled runs** (**Always allow** in the Code tab), after which later runs wouldn't ask. Now the option reads **Allow for 30 days**, and the task asks again 30 days after the user chooses it.

**A scheduled task in the Code tab.** Its owner chose **Always allow** before the key was set, which saved an allow rule in Claude Code's own settings. The rule keeps working until someone removes it from the project's `.claude/settings.local.json`. Neither a lifetime of `0` nor `mcpPersistentAlwaysAllowEnabled` at `false` would stop it. Had the tool been a write tool of the built-in Microsoft 365 connector, the saved rule wouldn't allow it in the scheduled run, and Code sessions would ignore the rule while `mcpPersistentAlwaysAllowEnabled` is `false`.

**A folder access approval.** It never expires, like browser and other built-in tool approvals.

**An account-wide Allow for all tasks grant in the Claude tab.** It doesn't expire, and neither does the account-wide **Always allow**; `mcpPersistentAlwaysAllowEnabled` affects both. Because the lifetime key is now set, scheduled runs stop using an **Allow for all tasks** approval for a plugin's own server or for a built-in Microsoft 365 write tool.